The Connectors tab is one of three tabs in "View effective role," a view in Claude Enterprise organizations that shows the combined result of all the custom roles a member holds. For each connector, such as Slack or Google Drive, the tab lists the effective permission level and names the role that grants it. Nothing can be edited here, because the whole view is read-only. Changing what the member can do means editing the custom roles assigned to that member's groups. The view is offered only for members set to "Custom" who have at least one custom role through a group.